**Browser sign-in switch on, with a gateway or Amazon Bedrock proxy**

Turning on **Allow Claude Code to sign in with the browser instead of the Entra broker** changes Claude Code in the terminal for a gateway or Amazon Bedrock proxy connection whose sign-in flow is `broker`. The next time a signed-in developer starts Claude Code, the organization's gateway or proxy replaces that developer's own provider settings and `apiKeyHelper`. From then on, Claude Code refuses each prompt until the developer does two things: approves the gateway's address and signs in with `/login`.